**I'm about to write a background thread that renews my federated Claude credentials on GKE every few minutes. Necessary, or am I duplicating something?**

You'd be duplicating the Anthropic SDK, provided that you gave it a token provider. With Workload Identity Federation on Google Cloud, a token provider is something that returns a fresh Google identity token from the metadata server, such as the function passed as `identity_token_provider` in Python. Google identity tokens expire after roughly 1 hour. The SDK calls your provider again and repeats the exchange automatically before expiry.

Shell scripts get no such help. If a script runs longer than the `expires_in` value (in seconds) that came back with the Claude API access token, it must refresh on a timer and repeat the exchange at `POST /v1/oauth/token` itself.